**Zoom Cobrowse: how does an agent get connected to the right customer?**

Through a PIN. Sessions in the Zoom Cobrowse SDK are PIN-based, and a secure 6-digit PIN is what links the customer to the agent. In the production flow that most teams implement first, the customer starts the session and the customer SDK receives a PIN, and the agent then joins by entering that customer PIN. The zoom-cobrowse-sdk skill in the Zoom plugin from Anthropic's knowledge-work-plugins repository lists this feature as "PIN-Based Sessions" and describes the six digits as the means of customer-to-agent connection.